# Glossary: terms for connecting an AKS pod to the Claude API with Entra Workload Identity

These entries describe Workload Identity Federation on Azure Kubernetes Service (AKS), where a pod obtains a Microsoft Entra token and exchanges it for an Anthropic access token.

**`api://AzureADTokenExchange`.** Entra's fixed audience for incoming Kubernetes service account tokens. It is set on the managed identity's federated credential and is unrelated to the Claude API audience.

**`azure-workload-identity` webhook.** The mutating webhook that injects `AZURE_FEDERATED_TOKEN_FILE`, `AZURE_CLIENT_ID` and `AZURE_TENANT_ID` into a pod that is labeled for workload identity and runs as an annotated service account.

**`azure.workload.identity/client-id`.** An annotation on the Kubernetes ServiceAccount. The webhook reads it to set `AZURE_CLIENT_ID`. The pod selects that ServiceAccount through `serviceAccountName`.

**`azure.workload.identity/use: "true"`.** The label that the pod must carry for the webhook to inject the variables.

**Claude API audience.** The app registration in the Entra tenant that represents the Claude API. Its client ID, written `<APP_ID>`, is the `aud` claim of the v2.0 Entra-issued token, the token that Anthropic checks.

**Client ID (managed identity).** Read with `az identity show --query clientId -o tsv`. The same value sits in the service account annotation, in `AZURE_CLIENT_ID`, and in the `azp` claim of a v2.0 Entra token. It identifies the user-assigned managed identity, whereas `<APP_ID>` identifies the audience app registration.

**Federation rule.** The Anthropic resource that decides which token claims allow an exchange. For an AKS workload it matches the `oid` claim.

**Object (principal) ID.** Read with `az identity show --query principalId -o tsv`. The Entra token repeats it in `sub` and in `oid`.